**A successful write that leaves Claude Desktop unable to connect**

Users' Claude Desktop apps can end up with an unusable connection even though the pipeline's configuration write was accepted. This is possible because the admin console runs extra checks before saving, and only the shared server checks apply to a direct write. When replacing the configuration through the Admin API's `desktop_config` endpoint, make sure `config` contains all the settings your provider needs, with user authentication among them.